The Teams write tools in Claude's Microsoft 365 connector cover sending a chat message, posting or replying in a channel, and starting a new chat. On Team and Enterprise plans, an admin can set each of these tools separately. They launched in September 2026, and an organization that added the connector before then may find them blocked by default until its admin turns them on.